**The project is definitely there, so why does the tags call say not found?**

*A teammate swears this claude.ai project is alive and in use. My request for its tags returns `404`. One of us has to be wrong, right?*

You can both be right. On the Admin API project tag endpoints, the beta API through which eligible Claude Enterprise organizations read and set labels such as `cost_code`, a `404` error doesn't prove that a project is gone. Projects protected with trusted devices return it even though they exist, and so do projects that claude.ai creates for a feature of its own. Deleted projects and other organizations' projects return the same status, among other cases. Checking whether your teammate's project is protected with trusted devices is a sensible first step.